**Vault `environment_variable` credentials by environment type**

Vault `environment_variable` credentials in Claude Managed Agents (beta) work by substituting the secret at Anthropic-managed egress. That makes them supported in `cloud` environments, where Anthropic runs the container and its networking. They are not yet supported in `self_hosted` environments: egress there is yours, so there is nowhere to substitute the secret. Self-hosted sessions should use MCP credentials or a host-side custom tool instead.